**The latency-optimize subcommand of the claude-api skill**

The claude-api skill includes a subcommand, `/claude-api latency-optimize`, for shortening the time per completed task in an application built on the Claude API. Its goal is either a shorter wait that the developer can trust or a direct answer to the question asked.

Whatever follows the subcommand is read as the request itself. It can be a path to the code, a change worth trying, a target, or a question, and the workflow starts from that text instead of asking again. A developer who describes a latency problem in plain words, without typing the subcommand, is handled identically.

There is no single correct way to use the workflow. One person wants one question answered, and another wants one idea tested. A third wants a list of options, a fourth wants a link to the right documentation page, and a fifth wants an unattended search for speedups. All five are intended uses. The developer chooses which changes get examined, how deep the work goes, how often to check in, what form the answer takes and when to stop. Where the request is silent, the workflow does the sensible thing, states its assumption and continues.

Six ground rules are the exception to this flexibility: they stay fixed because they protect the result. One of them concerns facts that shift over time. Availability, parameters, headers, limits and prices must come from a documentation page fetched during the current session, not from memory or from the latency guide itself. If the fetched page disagrees with the guide, the page wins. Another rule governs honesty in conclusions: a difference that lies inside the measurement noise is reported as "can't tell", and an investigation may properly end with "no changes recommended".